**I'm new to Anthropic's Small Business plugin. If Claude drafts a sales email for me and finds no real reason to be contacting that person, I assume it flags that to me somehow. Is that right, and what would it say?**

That's right. The plugin's outreach-composer skill includes a draft checklist called the Slop Test, which gives Claude a sample note for the business owner when a draft has no hook, meaning nothing specific to reference:

```
No specific trigger on this one, so it's a straight cold intro. Shorter on
purpose — there's nothing to reference and pretending otherwise is worse.
```

The note tells the owner that no trigger exists, that the email is a plain cold introduction, and that its short length is deliberate.